A warehouse-robotics firm discovered during a meeting that a security sign-off had been wiped by an engineer nobody expected to touch it. The firm knows who normally looks after those records and wants to hear about edits by anyone else.

The Compliance API Activity Feed records changes to Security posture attestations (sign-offs on security controls). Anthropic's sample allowlist rule alerts when one is recorded, changed, saved again, or cleared by someone not on your list of people who manage attestations. Keep their `user_id` values in your security information and event management (SIEM) system as `allowed_user_ids`, a name of your own:

```sql
type == "org_security_control_attestation_updated"
AND actor.type != "system_actor"
AND NOT (actor.type == "user_actor" AND actor.user_id IN allowed_user_ids)
```

Only a listed `user_actor` or a `system_actor` passes silently. Every other actor fires the rule, whatever its type.